**`api_actor` and `user_actor` in a plugin's `created_by`**

`api_actor` and `user_actor` are two `type` values of `created_by` in the Claude Enterprise Plugins API. The first marks creation with an API key, the second creation by a person in claude.ai:

```json
{"type": "api_actor", "api_key_id": "apikey_..."}
```

```json
{"type": "user_actor", "user_id": "user_...", "email_address": "..."}
```

`email_address` might be `null`. Other actor types might appear, so handle unfamiliar values. The whole field is `null` when no creator is recorded, such as for plugins synchronized from Git.